`grade` and its optional sibling `explanation` record the outcome of a case on a `results.jsonl` row in an eval made with `/claude-api build-eval` for a Claude app. Three shapes are valid for `grade`: a bool, a number, or a dict of the form `{metric_id: number}`. `explanation` has the form `{metric_id: str}` and is meant for rubrics applied by a judge model.

```json
{"grade": {"accuracy": 1.0}, "explanation": {"accuracy": "Matches the expected answer."}}
```

The metric id `accuracy` here is only an example.